Suppose the second of three actions fails in a computer use batch from `computer_toolset_20260801`. To replan on its next turn, Claude reads which steps worked, which broke and which were skipped. The first action receives its ordinary `tool_result`, the second an explanation of the failure, and the third the fixed halt text `Not executed: an earlier computer action in this turn failed.` Both the failed and the skipped results are flagged with `is_error: true`.